mcp-tunnels is a plugin written by Anthropic and kept under `plugins/mcp-tunnels` in the GitHub repository anthropics/claude-plugins-official. It connects Claude to an MCP server that runs inside a private network, using an Anthropic MCP tunnel. All traffic travels over an outbound-only connection, so the origin needs no inbound ports, no public exposure and no IP allowlisting.